Detectors in the fraud-detection skill of Anthropic's anthropics/healthcare repository attach two DuckDB databases side by side, the public reference tables and the payer's claims corpus:

```sql
ATTACH '<dataRoot>/data-cache/reference/<q>/reference.duckdb' AS ref (READ_ONLY);
ATTACH '<dataRoot>/data-cache/corpus.duckdb'                  AS corpus;
```

The reference database takes the alias `ref` and is opened read-only through the `READ_ONLY` option. The claims database takes the alias `corpus`, and its statement carries no such option.